**Will a support agent lose its notebook?**

After seeing 403 errors on memory calls, the developer of a customer support agent worries that it can no longer keep notes on past tickets. She starts sketching a separate database as a replacement.

That workaround is unnecessary. In Claude Managed Agents (beta, header `managed-agents-2026-04-01`), the memory store restrictions for `limited` cloud sandboxes apply only to Claude API calls, such as a request that creates a memory or archives a store. Memory stores are also mounted in the sandbox under `/mnt/memory/`, and the agent can still read and write the files there.

What the agent may do with those files is set by each store's access mode. She has the agent record ticket notes as files in the mounted store, checks that its access mode allows writing, and removes the API write calls from the sandbox code.